The `system` parameter can remain a plain string when a Claude API request uses automatic prompt caching, the mode where a top-level `cache_control` caches the last cacheable block. Because the cache setting lives on the request, the system prompt needs no conversion into an array of text blocks. A TypeScript SDK call looks like this:

```typescript
const response = await client.messages.create({
  model: "claude-opus-5-6",
  max_tokens: 16000,
  cache_control: { type: "ephemeral" },
  system: "You are an expert on this large document...",
  messages: [{ role: "user", content: "Summarize the key points" }],
});
```